# How to build the StockPilot inventory report in one script

These steps follow the `weekly-report` skill from StockPilot, the inventory-agent workshop in Anthropic's anthropics/cwc-workshops repository. The skill directs Claude to generate the report with a single Python script run through code execution.

1. **Load the files once.** The script reads the CSVs a single time and does all its computation from there. The skill's reason is their size: stock_levels has about 67k rows.
2. **Find current stock.** Take the latest-date rows of `/mnt/user/data/stock_levels.csv` and join them with `/mnt/user/data/products.csv`. That join is the data source for both stockouts and low stock.
3. **Average recent sales.** Use the last 14 days of `/mnt/user/data/sales_history.csv` to get average daily sales.
4. **Compute days of cover.** This figure is the number of days that current stock would last at that sales rate:

   ```
   on_hand / avg_daily_sales
   ```

5. **Read the open purchase orders.** They are not in the CSVs under `/mnt/user/data/`; they come from `/mnt/user/sinks/purchase_orders.jsonl`.
6. **Print markdown.** The same script that loaded and computed the data also emits the report.

Two habits are excluded. The skill says not to make per-SKU tool calls, meaning separate calls for each product identifier. It also says not to page through the data with tool calls, and it calls such paging "exactly the pattern this skill replaces."